Coaches using a sports statistics app pay for their own chat with Claude about game data. When the developer adds a button that has Claude run code to compute season averages, every press returns `400 invalid_request_error` with no error code.

The app charges clubs through linked billing, a Claude API beta that bills a customer's Claude organization. A request can't both bill a customer and use billable code execution features; the combination is refused with this 400.

The fix is to send the code-running request as the app's operator service account, the service account that operates the OAuth app, billed to the developer's organization. The chat requests can keep billing the clubs.

There is one exception. If Anthropic has limited the developer's organization to billing customers, it can't pay for requests itself, so this fix doesn't work for it.